Labels like `s1` and `s2` seemed good enough when a Java developer hooked a restaurant-inventory agent to a supplier's server and a point-of-sale server. Now the logs are hard to read, and he keeps mixing up which tool settings belong to which server.

The label matters in two places in the Claude Managed Agents MCP connector (beta). The `name` given to a Model Context Protocol (MCP) server in `mcp_servers` is the value that the matching `mcp_toolset` entry in `tools` cites as `mcp_server_name` (`mcpServerName` in Java and PHP, `McpServerName` in C#, `MCPServerName` in Go). The same name appears on MCP tool events in the session event stream.

Renaming `s1` to `supplier` therefore clarifies his logs, provided the toolset changes with it:

```json
{ "type": "mcp_toolset", "mcp_server_name": "supplier" }
```